The `*` wildcard at the end of `subject_prefix`, a field on a Workload Identity Federation rule, admits to the Claude API any workload whose SPIFFE ID starts with the text before it. For identities issued by Idira Secure Workload Access, write a `/` immediately ahead of the `*`, as in:

```
spiffe://prod.example.com/k8s-nodegroup/ns/my-namespace/sa/my-service-account/*
```

If that slash is dropped, the rule matches `my-service-account-2` as well as `my-service-account`.